**Q: Plugin usage stops at 100 rows. How do I get the rest? Page numbers?**

There are no page numbers. The Claude API's Get Plugin Usage endpoint returns 100 results per page by default, and `limit` sets anything from 1 to 1000. To continue, take the `next_page` value from the previous response and send it as `page`:

```
GET /v1/organizations/analytics/plugins?date=2026-03-02&limit=1000
GET /v1/organizations/analytics/plugins?date=2026-03-02&limit=1000&page={next_page}
```

The `page` value is an opaque cursor, so pass it back as received rather than building or parsing it. Responses broken out with `group_by[]` paginate the same way.